# How to delete one memory from a memory store on Amazon Bedrock

The Claude API on Amazon Bedrock has a beta endpoint, Delete a Memory, that removes a single memory from a memory store, the container that holds memories. Its route is `DELETE /anthropic/v1/memory_stores/{memory_store_id}/memories/{memory_id}`.

**1. Collect the two IDs.** Both are strings and both go in the URL path. `memory_store_id` names the store and looks like `memstore_...`. `memory_id` names the memory you want removed and looks like `mem_...`. The command below reads them from `MEMORY_STORE_ID` and `MEMORY_ID`.

**2. Set your AWS variables.** The request goes to `bedrock.$AWS_REGION.amazonaws.com` and is signed with AWS Signature Version 4 (SigV4), using `AWS_ACCESS_KEY_ID`, `AWS_SECRET_ACCESS_KEY` and `AWS_SESSION_TOKEN`.

**3. Send the request.**

```bash
curl https://bedrock.$AWS_REGION.amazonaws.com/anthropic/v1/memory_stores/$MEMORY_STORE_ID/memories/$MEMORY_ID \
    -X DELETE \
    -H 'anthropic-version: 2026-10-21' \
    -H 'anthropic-beta: managed-agents-2026-04-01' \
    --aws-sigv4 "aws:amz:$AWS_REGION:bedrock" \
    --user "$AWS_ACCESS_KEY_ID:$AWS_SECRET_ACCESS_KEY" \
    -H "x-amz-security-token: $AWS_SESSION_TOKEN"
```

The two Anthropic headers are optional on this endpoint. `anthropic-version` takes a string, here `2026-10-21`. `anthropic-beta` takes an array of AnthropicBeta values, and this call passes one of them, `managed-agents-2026-04-01`.

**4. Read the confirmation.** A successful call answers with status 200 and a `BetaManagedAgentsDeletedMemory` object. With placeholder values in the ID fields, the body has this shape:

```json
{
  "id": "id",
  "memory_id": "memory_id",
  "type": "memory_deleted"
}
```

The `type` value `memory_deleted` marks the object as a deletion confirmation.